The sole engineer behind a meal-delivery support bot has been sketching a home-made dashboard. It would plot how close the bot comes to its Claude API limits through the week and whether caching improved after a prompt rewrite. Before writing any collection code, he checks what the platform already shows.

Anthropic launched rate limit charts in the Console's Usage page on September 5, 2025. The charts allowed developers to monitor two things over time: API rate limit usage and caching rates. Those are the two plots in his sketch, so he can open the Usage page and read the trends there. At launch the page was at `console.anthropic.com/settings/usage`. On September 16, 2025, the Anthropic Console was renamed the Claude Console at platform.claude.com, with the old address set to redirect automatically after January 12, 2026.